**How quickly does an open Claude Desktop notice that I changed its managed configuration? I thought it only read settings at launch.**

A running Claude Desktop checks for a changed managed configuration on a timer, every 10 minutes by default. The key `configRecheckIntervalMinutes`, labeled "Configuration re-check interval" in the app, sets the minutes between those checks. It is an integer from 2 to 30, available since version 1.46388.1, and a blank value means 10 minutes.

Noticing a change is separate from applying one that needs a restart. Such a change starts the `relaunchEnforcementHours` countdown, which is the number of hours users can keep working before a restart dialog blocks the app. That window is 24 hours when unset.